A freelance wedding planner has one seating-chart and invitation project on claude.ai/design that she uses every season. She wants it inside Claude before the standalone site closes on December 14, 2026.

She can move that single project from standalone Claude Design, and since only a project's owner can move it, she has to do it herself:

1. Open the project at claude.ai/design.
2. Start the review from the pop-up or from the banner at the top of the project.
3. Read what moves, what will work differently, and what stays behind. A .zip copy can be downloaded here.
4. Confirm, and keep the tab open until the move finishes.

The project then appears as an artifact on the Artifacts page in Claude. The standalone copy becomes read-only for everyone, and this can't be undone.